Can a PDF that Claude analyzes be processed without its data being retained? The feature that reads PDFs is eligible for that arrangement, which Claude Platform calls zero data retention, and `/v1/messages` is the one endpoint named as applicable. The status is not unconditional across models, since Covered Models are subject to restrictions. A developer therefore has two things to confirm for a PDF request: which endpoint receives it, and whether the chosen model is one of the Covered Models.